Workload Authorization Grant (WAG), an open standard built on OAuth, works through an exchange. Each agent gets its own short-lived credential from its platform, such as Claude Tag or Claude Managed Agents. The agent presents that credential to the authorization server of the system it wants to use. The authorization server checks that the credential came from a trusted platform and returns an access token.